A car-sharing company's developer is writing the internal summary for a new filter that refuses tagged documents uploaded to Claude. The draft claims that tagged files "cannot" be uploaded.

That overstates what a Microsoft Purview sensitivity label rule does in Inference hooks file checks (beta) for Claude Enterprise. The AI security server decides allow or deny from the labels Anthropic reads in the file, and a label is only text in that file. Anyone able to edit the document can change the label or remove it. The rule catches mistakes, such as attaching the wrong spreadsheet, and it doesn't stop a member who sets out to get around it.

Two practices follow. The server shouldn't allow a file only because no label was found. The developer should also test the rule with files the company labeled before relying on it.